**I ran my prompt through Claude one time and the answer was exactly what I wanted. That means it's ready for production, right?**

One good result doesn't establish that. Testing a prompt once and deciding it's good enough carries a significant risk that it breaks in production when users provide unexpected inputs. Your single run showed how the prompt handled the input you chose, and real users will send inputs you didn't anticipate.

A more dependable route is prompt evaluation, meaning automated testing that measures how well a prompt works. Run the prompt through an evaluation pipeline to score it across a broader range of test cases, then revise it based on those objective metrics. This costs more effort than a single test but gives much more confidence.